# Troubleshooting: `uiState.get` Returns Null in the email-agent Demo

**Applies to:** TypeScript actions and listeners built to the UI State and Components Specification, the design document of the email-agent demo in `anthropics/claude-agent-sdk-demos`. UI state is the persistent, structured data that the demo's components display.

**Symptom.** A lookup produces null where data was expected:

```typescript
const board = await uiState.get<TaskBoardState>("task_board");
// board === null
```

**What null means.** The operation is declared as `uiState.get<T>(stateId: string): Promise<T | null>`. It fetches a state by ID, and null is its defined answer when no such state exists. Calling code should always be prepared for it.

**Check the state ID.** Every state instance is identified by a unique ID and carries a strongly typed data object that conforms to its template's type. `"task_board"` and `"task_board:session123"` are different strings, so compare the ID in the lookup with the ID under which the data was written.

**Check the template and the logs.** State templates are TypeScript files in `agent/custom_scripts/ui-states/`, for example `task-board.ts`, `package-tracker.ts` or `financial-dashboard.ts`. Confirm that the `id` declared there is spelled as your code spells it. Note that the file `financial-dashboard.ts` uses a hyphen while the ID `"financial_dashboard"` uses an underscore. Dated UI state logs are kept at `agent/custom_scripts/.logs/ui-states/{date}.jsonl`.

**Related symptom: data exists but the screen is stale.** Storage and notification use separate channels. The state is kept in a database and accessed through HTTP endpoints, whereas updates are broadcast to all connected clients over WebSocket, and that broadcast is how components re-render automatically on a change. When the stored value is right and the view is old, examine the client's WebSocket connection.